Marcus writes crime novels and talks with Claude about his detective series most days. Tonight he wants to brainstorm a children's picture book with a clean slate: nothing from his thriller work should shape the ideas, and the picture book shouldn't carry into future sessions. His habit has been to open with "ignore everything you know about me." Claude has a direct control for this. Before starting the conversation, he opens the **+** menu and turns off **Memory**. That conversation then neither draws on his memory nor adds anything to it. Timing matters: the switch is turned off ahead of the conversation, so Marcus should do it before he types his first message.